Two kinds of billing appear in Anthropic's November 23, 2026 announcement of Claude Ship, its beta product for GitHub pull requests. Token-based charges through usage credits, outside the plan's included usage, apply to the Claude Ship agents. Regular Claude Code usage is what gets counted when a user instead has Claude open and review the pull request by running the `/ship` command.